The developer of a bedtime story app, which never streams, was about to write a cleanup step for replies that a second model had finished. It turned out to be unnecessary. With the Claude API's server-side fallback beta (`server-side-fallback-2026-07-01`), a `fallback` block marks where one model declined and another took over. In a non-streaming response those blocks come first, followed by the fallback model's content, so the assistant turn goes back unchanged.

Edits matter in one situation: a refusal partway through a stream, which leaves blocks ahead of the last `fallback` block. Even then, `text` blocks are kept wherever they sit, everything after the last `fallback` block is kept, and the `fallback` block stays in place. Only earlier thinking, connector text and certain tool blocks get removed. Requests that enable Resumable Messages follow different rules for which blocks stay in `content`.